**Beginner question: which fields in my results rows will people actually see in the hill-climbing report, apart from scores?**

For an eval hill-climb on a Claude app (`/claude-api hillclimb`), the report uses four descriptive fields from each `results.jsonl` row:

- `prompt`: shown in the report, so store the full prompt text.
- `tags`: an ordered list whose first item, `tags[0]`, is the primary grouping key. With `["topic-a", "hard"]`, the case groups under `topic-a`.
- `attachments` (optional): a list of `{kind: "image"|"file"|"url", ref, alt?}` items shown alongside the prompt.
- `meta` (optional): any dict, surfaced in the transcript header.

The full viewer renders attachments. The lite report doesn't; it links each trace file, and you open the referenced files directly.